**Which model ID and `max_tokens` do Anthropic's Python moderation samples use?**

Both samples use `claude-haiku-4-5-20251001` with `max_tokens=200`. One of them, `moderate_message`, returns a yes-or-no violation verdict, and the other, `assess_risk_level`, returns a risk score, but the request is identical in each:

```python
import anthropic

client = anthropic.Anthropic()

response = client.messages.create(
    model="claude-haiku-4-5-20251001",  # Using the Haiku model for lower costs
    max_tokens=200,
    messages=[{"role": "user", "content": assessment_prompt}],
)
```

Here `assessment_prompt` is the string that holds the content to check, the unsafe categories and the required JSON format. All of it travels as one user message. The Haiku model was chosen to keep costs lower.